**Q: No S3 anywhere in my setup. Can creating a Bedrock Managed Agents session with starting messages still error out because of the sandbox?**

Yes, it can. In Claude Managed Agents on Amazon Bedrock (beta), for a session with no S3 resource and no S3 skills folder, a Create Session request (POST `/anthropic/v1/sessions`) that carries `initial_events` can wait for the sandbox, and it can fail if the sandbox does not start. Your code should be ready for that failure. Sessions with an `s3_mount` or `s3_object` resource behave differently: there the request tries to start the sandbox without waiting, and the session is created even when the sandbox does not start.